**What goes in the Model list for Bedrock, and is it required?**

*Claude Desktop on 3P, Bedrock provider. What format does the model entry take? Can I skip it?*

Enter the Amazon Bedrock inference-profile ID. In the in-app configuration window, go to **Models** and add a **Model list** entry such as:

```
us.anthropic.claude-sonnet-5
```

In AWS GovCloud (US) regions, the ID begins with `us-gov.` where this example has `us.`.

Whether you can skip the list depends on the credential. If the app authenticates with a bearer token (an Amazon Bedrock API key) or with a credential helper (an executable that prints a bearer token), the model list is optional. For the other authentication approaches, add the inference-profile IDs of the Claude models that you want to deploy.